Capturing every session with no sampling, and having agents review those that matter most, is presented as a way to avoid missing any critical user experience or bug report. The claim appears under the heading "Cost-effective" in the Claude marketplace listing for Subtext, a session replay product that is built for agents instead of humans.